Three screens of system prompt at a land-surveying firm explain how to lay out Word reports and handle PDFs. The developer maintains that text by hand and has just been asked to add slide decks.

Claude Managed Agents has ready-made help for this. Anthropic provides pre-built skills (reusable resources that the agent loads on demand) for common document tasks in PowerPoint, Excel, Word and PDF. You do not author them. Each is referenced by name, with `type` set to `"anthropic"` and `skill_id` set to `"pptx"`, `"xlsx"`, `"docx"` or `"pdf"`. Once attached, a skill is used automatically when it is relevant to the task.

With the TypeScript SDK:

```ts
const agent = await client.beta.agents.create({
  name: "Survey Report Agent",
  model: "claude-opus-5-6",
  system: "You prepare land-survey deliverables.",
  skills: [
    { type: "anthropic", skill_id: "docx" },
    { type: "anthropic", skill_id: "pdf" },
    { type: "anthropic", skill_id: "pptx" },
  ],
});
```